**Briefing: intervention-specific toxicities in the clinical-trial-protocol skill**

*Subject.* The Step 3 subskill of the clinical-trial-protocol skill, part of Anthropic's anthropics/healthcare repository, includes a template for toxicities tied to the type of therapy under study. It belongs to Section 6.2, Dose Modifications, of the preliminary protocols that the skill generates.

*Coverage by therapy type.* For immunotherapy, the listed events are immune-related pneumonitis, colitis/diarrhea, hepatitis, endocrinopathies (thyroid, pituitary, adrenal) and dermatitis. These come with management algorithms that give corticosteroid dosing (prednisone 1-2 mg/kg/day), a taper schedule and resumption criteria. Chemotherapy protocols address peripheral neuropathy, ototoxicity, cardiotoxicity with LVEF (left ventricular ejection fraction) thresholds, and mucositis/stomatitis. Targeted therapy protocols address rash, diarrhea, hypertension, hand-foot syndrome and target-specific toxicities.

*The example row.* Grade 2 pneumonitis shows the intended format. The intervention is held, and prednisone 1 mg/kg/day is given and tapered over 4-6 weeks. Dosing resumes at a reduced level only when two conditions are both met: the pneumonitis has resolved to Grade ≤1, and the steroid taper is complete. Grade 3-4 pneumonitis, or a recurrence at Grade 2, leads to discontinuation.

*Relation to the general hold rules.* The skill's general toxicity management guidelines give four grounds for holding the intervention. The first is any Grade 4 toxicity, with specific exceptions such as lab abnormalities without clinical sequelae. The others are symptomatic or clinically significant Grade 3 toxicity, specified organ toxicities at lower grades, and toxicity that cannot be managed with supportive care. A standard hold continues until resolution to Grade ≤1 or baseline. If resolution does not occur within the maximum hold that the protocol specifies, the intervention is permanently discontinued.

*Caution.* According to its README, the skill's output does not constitute official FDA or IRB determination or approval.